**Checking how much a Claude API credit is worth and when it expires**

How large a credit is and the date on which it expires are both displayed next to the credit itself in the Claude Console. A Max, Ultra, or Team subscriber who wants those two figures for their monthly API credits, or for any other credit in the organization, can read them by opening the Console organization linked to their Claude plan and going to Settings > Billing.